Zoom User Authorization OAuth, whose grant type is `authorization_code`, is the flow for building a SaaS app for other Zoom users. The OAuth guide of the Zoom plugin, a partner-built Claude plugin in anthropics/knowledge-work-plugins, says it fits when users authorize the app to act on their behalf and per-user access control is needed. Its required credentials are a Client ID, a Client Secret and a Redirect URI, and the Redirect URI must match the marketplace app configuration.